The Connector options step (Step 12) of the `onboarding` skill in the Claude for Manufacturing plugin examines each system in a fixed order of three rungs, under the rule "Stop at the first rung that answers." Rung one is the plugin's registry of known systems. Rung two applies when the registry has no row for the system, and is a search for an MCP server published by the vendor. Rung three applies when there is no MCP, and gives the registry's access tier for that kind of system.